At his previous job, a pricing analyst named Tomás turned on outside data tools for Claude himself, in his own Claude settings. His new employer runs Claude for Excel through Amazon Bedrock, and he can't work out who decides which tools he gets.

The answer depends on the connection mode. Connectors give Claude context from external tools beyond the open file or email. When Claude for M365 connects through a third-party platform such as Amazon Bedrock, Google Cloud Vertex AI, Microsoft Foundry, or an LLM gateway, the connectors are the MCP servers that the admin configures. Enabling them in Claude settings applies to signing in directly with a Claude account.

Tomás therefore needs to ask his admin about the tool he wants. The feature comparison in "Use Claude for M365 with third-party platforms" shows the current status by connection mode.